The study-coach skill in the Studytote plugin for Claude describes how to tutor a student with Studytote. The plugin's marketplace listing says to use it whenever a student asks for help with a course, homework, an assignment, an exam, flashcards or a study plan, with the added condition that the Studytote tools are available. It is one of five study-coaching skills that the plugin adds.